**Which version headers to send**

Tomasz is writing a small HTTP wrapper for a hospitality group's internal tools. It has to edit the secrets that Claude Tag uses to reach the booking system, and he wants to know which version strings to set in it.

The call he needs is Update Bundle Credential, a beta endpoint of the Claude API. It changes a Bundle credential, a secret that a Claude Tag Bundle holds for an outside service. The documented example request sends two versioning headers together:

```
anthropic-version: 2026-10-21
anthropic-beta: experimental-claude-tag-2026-10-21
```

The two values end in the same date, but only the beta value has the prefix `experimental-claude-tag-`. Both headers are listed as optional, and `anthropic-beta` is typed as an array of beta values. Tomasz copies the pair into his wrapper so that his `POST` to `/v1/organizations/claude_tag/bundles/{bundle_id}/credentials/{credential_id}` matches the example.